A developer running a recipe website wants Claude to open and correct recipe text files directly, since editors currently paste suggested fixes in by hand. Before building anything, she needs to tell her manager how this file editing will be billed.

The feature that fits is the text editor tool on Claude Platform, an Anthropic-defined tool that lets Claude view, create and edit files through the Messages API. Its pricing structure is the same as that of other tools used with Claude. Input and output tokens are charged at the standard rates of whichever Claude model handles the request. On top of those base tokens, the tool itself requires additional input tokens.

Her estimate therefore has two parts: the base input and output tokens for the work, and the extra input tokens for including the tool. Both are priced at the chosen model's token rates.